**Q: Where does the MCP client live? Inside the MCP server?**

It lives on the application side. In the Model Context Protocol (MCP) architecture shown in the Claude Academy course "Building with the Claude API", the application's own server contains the MCP client, and the MCP server is separate from it. The word "server" therefore refers to two different things: your application's server, which holds the client, and the MCP server, which offers functionality such as tools. Communication between the MCP client and the MCP server runs in both directions. The client sends requests, for example to list tools or to call one, and the MCP server sends each result back to the client.